Did a private knowledge base have to settle for weaker citations than web search offered? According to Anthropic's Claude Platform release note of July 3, 2025, it no longer did. A feature launched in beta that day matched web search in citation quality, and it eliminated the need for the document workarounds that custom knowledge base applications had used to obtain citations from Claude. That feature was search result content blocks, through which tools return attributed search results.